Outbound traffic at a cancer center is blocked unless someone files a change request. Olena, the network engineer, has been asked to open what staff computers need for local Cowork sessions in Claude Desktop, and the request form asks for hosts, protocol and port.

For Cowork (local mode) under the HIPAA configuration on Claude Enterprise, she allows the Anthropic hosts listed in the Desktop network access requirements through both the proxy and the firewall. Claude Desktop reaches them over HTTPS on port 443.

The HIPAA setup depends on three of those hosts:

```
claude.ai
api.anthropic.com
downloads.claude.ai
```

These three are part of the list, so her request should cover all the hosts in the requirements. Allowing network access is one of the preparation tasks that Anthropic recommends completing before the organization's Primary Owner applies the HIPAA configuration.